Two processes cooperate when a self-hosted Claude Managed Agents deployment uses one container per session. The inner process runs as the container's entrypoint: either `ant beta:worker run --workdir <dir>`, or the SDK worker when memory stores are attached to the session. The outer process is the `ant` CLI poller, which executes a script of yours for every work item, and that script can launch the container. You supply the script through the `--on-work` flag of `ant beta:worker poll`.